# Reviewing a change ticket: new KMS key for a self-built S3 storage bucket

An infrastructure team runs customer-owned storage on Amazon S3 for Enterprise Frontier Safeguards (beta) on Claude Platform. The team created the bucket's IAM roles with its own tooling, activated the bucket, and hasn't attached it to any workspace. The ticket reads:

> 1. Give the `transcripts` and `review` roles permission to use the new key.
> 2. Point the bucket's default encryption at the new key.
> 3. Attach the bucket to the workspace.

The reviewer returned it with these comments.

**The first and last steps are missing.** The procedure opens by deleting the External Storage, which is the bucket's registration with Anthropic. It closes by registering the bucket again and activating it. Attaching comes after that.

**Step 1 covers too few roles.** Every role needs to use the new key, with `media-erasure` as the single exception. The `transcripts` and `review` roles need a second edit, because their write conditions name the key.

**Nothing addresses the key policy.** The new key's policy has to let Amazon S3 call `kms:GenerateDataKey`, as the setup file's key policy does. S3 Inventory relies on this to deliver its daily reports.

**Step 2 should say how the key is named.** Use its key ARN, and confirm that the key meets the bucket key requirements for setups built with your own tooling.

The approved order:

1. Delete the External Storage.
2. Update all roles except `media-erasure`, write conditions included.
3. Allow `kms:GenerateDataKey` for Amazon S3 in the new key's policy.
4. Set default encryption to the new key's ARN.
5. Register the bucket again and activate it.